**A customer is upset: our app showed them a billing error, yet they were still charged something for that request. Is that a bug?**

It can be the expected result. In Claude Platform OAuth linked billing (beta), the error `linked_organization_billing_unavailable` can cut a reply after Claude has started it, usually because the customer's credit ran out. No one pays for the reply that was cut, neither the customer nor you.

Steps that the request had already finished are treated differently. If Claude completed a turn before a web search, for instance, and the cut came in the reply after it, the customer pays for that finished turn. A request that the Claude API refuses before Claude starts any reply bills no one.